**Q: First time making one of these Agent Skills. Is there anything that will walk me through it, or am I on my own with a blank file?**

Anthropic offers two aids. The skill-creator skill, found in Anthropic's public skills repository, can guide you through the steps of creating an Agent Skill: identifying a repeated task, writing the SKILL.md file that the skill is built around, adding scripts and reference files, installing, and testing. It is itself a skill, and it leads you through the process interactively. The second aid is Anthropic's guide "Skill authoring best practices," which covers what makes a skill work well. Use skill-creator for help with the process and read the guide for advice on quality.